A technical lead has two weeks to recommend a foundation for her company's agent product and needs to decide what to test it on and what to examine. A worked example from another team would help her frame the review.

When Cresta considered the Claude Agent SDK for Conductor, its builder of customer experience agents, the team evaluated the SDK against the work Conductor needed to perform. That work meant tasks with multiple steps, substantial context, and repeated tool use. Cresta's review also covered five areas across the implementation: data privacy, tenant architecture, organization-level key distribution, controls, and observability. The SDK now sits beneath Conductor as a general-purpose execution harness, according to Anthropic's October 5, 2026 profile, managing the work of gathering context, calling tools, and writing and running code.